An administrator on Claude Platform who asks how long encrypted request content lives in the organization's bucket gets a bounded answer: a limited number of days, up to 28, counted from when the request was sent. That content is Sealed Safety Data, which serves automated safety monitoring and which the customer's team can't read. The time limit is the retention period set by Enterprise Frontier Safeguards (EFS), a beta feature.